The customer session record is the server-side object that most real Zoom Cobrowse implementations create first, ahead of the customer and agent tokens, according to the "Two Roles Pattern" guide in the partner-built Zoom plugin for Claude. It holds four items:

- `session_id`
- a generated PIN
- a status, either `active` or `revoked`
- an expiry timestamp

The two roles in the pattern's name are the customer session (`role_type=1`) and the agent session (`role_type=2`).